A build engineer named Tomás wants machine-readable test results for a Claude Code plugin so that his pipeline can parse them. From the plugin's root directory he types the flag first and the directory last, and the command rejects it:

```bash
claude plugin eval --json .
```

The error is `--json output path must end in .json`. The `claude plugin eval` command runs a plugin against its eval cases, and its `--json` flag can take an output path. Because Tomás placed the target, `.`, after `--json`, it was read as that output path instead of as the plugin to test.

He has two fixes. He can put the target first:

```bash
claude plugin eval . --json
```

He can also give `--json` an explicit path ending in `.json`:

```bash
claude plugin eval . --json results.json
```